**When Anthropic ships a new Claude API version, does my installed TypeScript SDK start using it right away? I'd assumed it always talks to the newest one.**

It doesn't follow the newest version automatically. In the Anthropic TypeScript SDK (`@anthropic-ai/sdk`), the API version is tied to the package's major version, the first number in a release such as 1.0.0. Your requests go out with whichever Claude API version was current at the time that major version was released. Release 1.0.0 of the SDK is the first one that uses API version `2026-10-21`. To work out which API version a deployed service is sending, look at the major version of `@anthropic-ai/sdk` that it has installed.